**Q: We were approved for EFS because our vendor asked us to apply. Our engineers also call the Claude API directly. Do we need a second application for that?**

You don't. An approval for Enterprise Frontier Safeguards (EFS, in beta) obtained through a vendor's link also covers requests that your company sends to Anthropic itself.

Those direct requests have their own setup, though. Follow the Finish setup step of the main Enterprise Frontier Safeguards apply process, the one for companies that weren't asked to apply by a vendor. For requests through the vendor's product, the vendor connects your bucket and key and turns on EFS. In both cases, EFS is for your organization's internal use only, unless Anthropic approves your company to offer EFS to your customers.